Comparing model configurations on an eval requires four running measurements per configuration: elapsed time, input tokens, output tokens and the number of examples a judge marks as passed. Cost then comes from the token totals and a pair of per-million-token prices, input first and output second:

```python
cost = in_tok / 1e6 * price[0] + out_tok / 1e6 * price[1]
```

Anthropic's eval-audit-and-sweep skill, part of the "Picking the Right Model" Code with Claude workshop in anthropics/cwc-workshops, gathers these in a sample function, `run_cell(model, thinking, effort, examples, run_one, judge, price)`, found in `sweep.md`. Its clock is `time.monotonic()`, read before and after each example. It is offered as a pattern to adapt, not code to paste unchanged.